The cold-start-interview skill in the ai-governance-legal plugin, from the anthropics/claude-for-legal repository, instructs Claude to call out explicitly what is missing from a team's AI governance and what risk that creates, adding "Don't soften it." A missing model inventory, meaning a register of the AI the company runs, is named "the first thing to fix." The skill's reasoning is that without one a team can't do a systematic impact assessment review or respond quickly to an incident.